**Q: For Zoom RTMS webhooks, I should send the 200 before I've actually handled the event, right? It feels backwards.**

Yes, that order is correct. The Zoom plugin in Anthropic's knowledge-work-plugins repository says in its RTMS webhooks reference that the handler should send HTTP 200 immediately and then process the event asynchronously. Awaiting heavy work before responding is marked as wrong, because Zoom may retry the webhook while it waits.

```javascript
// CORRECT: Respond first, process async
app.post('/webhook', (req, res) => {
  res.status(200).send();  // IMMEDIATELY!

  // Then process asynchronously
  handleRTMSEvent(req.body);
});

// WRONG: Processing before responding
app.post('/webhook', async (req, res) => {
  await heavyProcessing(req.body);  // Zoom may retry while waiting!
  res.status(200).send();
});
```

A retry matters because it opens a second connection, which displaces the first one on that stream.